The sample code under "Run the SDK worker inside the sandbox" reads the environment key, the credential in `ANTHROPIC_ENVIRONMENT_KEY`. For production workers on a self-hosted Claude Managed Agents server, those samples don't work as written. A session's container on such a server is not given the environment key, because that key is valid for every session in the environment. It is given the work item's secret, which covers one session, so the samples need changes before you use them there.